**Symbols like θ or K in the Clinical Trial Forecast report text: allowed or not?**

Not allowed. The Clinical Trial Forecast skill builds a Monte Carlo simulation model, and its copy-editing prompt (`copyedit_section.md` in Anthropic's life-sciences repository) keeps that model's own private vocabulary out of the edited text. Three kinds of term are named: parameter ids, symbols (θ, K, W, R), and labels that the model gave to a component or a scenario.

In their place, Claude is told to say what the thing is. For a scenario, it must also say what the scenario assumes. The ban covers only the model's internal names; standard trade terms such as estimand or conditional power are welcome in the text.